`organization_id`, combined with a key bound to the parent organization, lets personal plugin downloads cross organization boundaries in the Claude Enterprise Plugins API. The key must hold `read:org_audit` or `read:compliance_org_data`. With it, a request that passes this query parameter can download files from plugins in members' personal marketplaces in any organization under that parent, as long as the named organization has access to the Plugins API. The Compliance API Activity Feed can log the download, without any guarantee that it will.